**Our team built an MCP client back when the spec defined request params inline. I've just noticed they were pulled out into separate named types. Are we out of compliance now, and do we need to rework anything to match?**

That restructuring alone leaves your client compliant. It comes from SEP-1319, a Model Context Protocol proposal created on 2025-08-08, under which a client or server that complied with the old specification structure remains compliant with the new decoupled one. The reason is that both structures produce identical JSON payloads. Whether the parameters of `tools/call` are written inline in `CallToolRequest` or referenced through the standalone `CallToolRequestParams` schema, the message sent is the same.

SEP-1319 is a Final, historical record, so protocol changes made after it was finalized have to be checked in the current specification and changelog.